Choosing a region for Terraform starts with which AWS-based Claude platform you're on. If it's Claude Managed Agents on Amazon Bedrock, pick from the regions that offer Claude Managed Agents. If it's Claude Platform on AWS, look up the region of your workspace and use that. The Anthropic Terraform provider takes the answer in `aws_region`, and it also needs your account number in `aws_account_id`. Neither argument is optional on either platform.

```hcl
provider "anthropic" {
  platform       = "bedrock"
  aws_region     = "us-east-1" # a region with Claude Managed Agents
  aws_account_id = "123456789012"
}
```